The Claude Code notice `Model "<name>" is restricted by your organization's settings. Using <model> instead.` means that the session began on an allowed model rather than the requested one. It appears when `--model`, `ANTHROPIC_MODEL`, or the `model` setting names a model that a Claude Enterprise admin has restricted in the claude.ai admin console. The same model is also missing from the `/model` picker. Both effects come from organization model restrictions, supported since v2.1.187.